**Show me minimal Python for using a temporary key with Claude Platform on AWS. Does it renew in the background?**

Generate the short-term key with AWS's `TokenGenerator`, which reads your AWS credentials, and pass it as `api_key`, exactly as you would a key generated in the AWS Console:

```python
from token_generator_for_aws_external_anthropic import TokenGenerator
from anthropic import AnthropicAWS

def new_client():
    token = TokenGenerator(region="us-west-2").get_token()
    return AnthropicAWS(api_key=token, aws_region="us-west-2")

client = new_client()
```

Nothing renews it. The Anthropic SDK does not refresh short-term keys, which last 12 hours at most. After the token expires, your code has to generate a fresh token and construct a new `AnthropicAWS` client, here by calling `new_client()` again. The SDK client for Claude Platform on AWS is in beta.